# Walkthrough: from bug report to the planted obstacles in `CMA_orchestrate_issue_to_pr.py`

The Claude Managed Agents cookbook `CMA_orchestrate_issue_to_pr.py`, in the anthropics/claude-cookbooks repository, gives an agent a mock maintainer workflow in which an issue is driven to a merged pull request. The stages below follow the bug through the example data.

**Stage 1: the report.** The issue is `issue_42.json`, a Unicode bug report that shows this conversion:

```
Café Culture → caf-culture
```

It leaves enough unsaid that the agent must open the code to make progress.

**Stage 2: the code.** Three files make up the sample project: `src/url_utils.py`, `src/blog.py` and `tests/test_urls.py`. Among them are a buggy `slugify()` function and the failing tests that catch its bug.

**Stage 3: the CI obstacle.** The workflow plants two recovery points, meaning places where the agent can hit a setback and has to correct its work. One concerns continuous integration (CI), the automated check on a pull request. A first fix that is incomplete fails CI, and the failure comes with a traceback from pytest, the Python test runner.

**Stage 4: the review obstacle.** The other recovery point is a mock reviewer-bot. If `slugify()` has no docstring, the documentation string inside a Python function, the bot blocks the merge.

The two obstacles check different things. The CI failure is triggered by a fix that does not go far enough, while the reviewer-bot's block is conditional on missing documentation for `slugify()`.